# Forum thread: "Webhook says my key failed, yet my requests still work"

**Question.** We use a customer-managed encryption key (CMEK) on the Claude API and subscribed to `external_key.failed` through organization webhooks (beta). It fired about 20 minutes after a colleague disabled the key. My test Messages API request returned normally. Is the event wrong?

**Accepted answer.** No. The event means that your key management service (KMS) keeps refusing Anthropic's use of the key, and it can reach you while requests are still going through. Requests can succeed for up to 1 hour after a key stops working, so a success only tells you that the key works or broke less than an hour ago. Repeat the test an hour after `external_key.failed`.

Your 20 minutes fits the usual pattern: within 30 minutes of someone disabling the key or removing Anthropic's access. That estimate assumes roughly one Messages API request a minute in each workspace that uses the key. Quieter workspaces take longer.

**Follow-up.** We re-enabled the key and still got an error two minutes later.

**Reply.** An error can linger for a few minutes after a fix. Check which error it is. `cmek_key_disabled` and `cmek_key_network_blocked` say that your KMS refuses Anthropic, whereas `cmek_key_unreachable` says that Anthropic can't reach your KMS. At the same traffic level, `external_key.recovered` usually arrives about 30 minutes after the key works again; it is sent when, after a failure event, Anthropic uses the key successfully.

**Another reply.** Whatever you build, don't let the two events be your sole alarm. Alert on those three errors in your Messages API client as well, and catch up on missed events at a regular interval.